**How to bring a new Claude Code status line script into use**

A Claude Code status line is a bar filled by a shell script that reads JSON session data from stdin. These steps catch problems before the script is wired in.

1. **Try the script on its own.** Before you put it in your settings, pipe mock input into it so that errors or hangs appear in your terminal:

   ```bash
   echo '{"model":{"display_name":"Opus"},"workspace":{"current_dir":"/home/user/project"},"context_window":{"used_percentage":25},"session_id":"test-session-abc"}' | ./statusline.sh
   ```

2. **Confirm that it prints something and succeeds.** Nothing is displayed until the script exits with code 0. Either a non-zero exit or empty output leaves the status line blank.

3. **Watch how long it takes.** The bar cannot refresh until a running script completes, so a slow script means outdated information on screen. Keep it quick.

4. **Add it to your settings**, for example in `~/.claude/settings.json`:

   ```json
   {
     "statusLine": {
       "type": "command",
       "command": "~/.claude/statusline.sh"
     }
   }
   ```

5. **Accept the workspace trust dialog.** A correct script still shows nothing in a folder you have not trusted. The `statusLine` setting runs a shell command, and for that reason Claude Code holds it to the workspace trust rule that governs hooks in settings files. You can satisfy the rule by accepting the dialog for the folder, or for a parent directory whose trust extends to it.